**My support console needs a "show earlier results" action for sessions, and the SDK iterator never offers one. What am I missing?**

The iterator is forward-only: SDK auto-pagination for Claude Managed Agents (beta) follows `next_page` and nothing else. Going back is a manual request. Read the `prev_page` cursor from the `GET /v1/sessions` response you're displaying and send it as `page`:

```
GET /v1/sessions?page=<prev_page from the current response>
anthropic-version: 2026-10-21
anthropic-beta: managed-agents-2026-04-01
x-api-key: <your key>
```

On the first page `prev_page` is `null`, which is your signal to disable the action. Limit the feature to sessions, since no other Managed Agents endpoint currently supports backward pagination.